**Worked example: two ways of checking work in Code with Claude workshops**

Suppose a developer works through two workshops from Anthropic's GitHub repository anthropics/cwc-workshops, and in each wants to know whether something works.

She begins with *Agent Battle* in `agent-battle/`. The competition lasts 45 minutes, and her job is to configure a Claude Managed Agent that controls a local game bot over MCP (Model Context Protocol). She can adjust four things: the system prompt, the skills, the MCP servers and the model. Ranking depends first on diamonds, where the highest count wins. Token use settles a tie, and the lower count prevails.

After rewriting the system prompt, she could commit to a run, which takes 5 minutes. The workshop also provides a quicker check, the decision-probe loop invoked with `--eval`, which tests a configuration change in roughly 30 seconds. At those figures, about ten probes take as long as one run, so she probes several edits before spending 5 minutes on the most promising one.

Her second workshop is *How We Claude Code* in `how-we-claude-code/`, a walkthrough of an AI-assisted product workflow in three phases. The first phase goes from an interview to a spec. In the second, four divergent design explorations are produced as static HTML. The third is an app built with Vite + React, and here the check is part of the product: the components emit a machine-readable DOM contract. An agent, or a CI (continuous integration) system, can use that contract to verify the components at runtime.